Page size versus plan limits is one thing to watch when managing Zoom users through the REST API. It is one of three pitfalls, alongside the admin-only scopes that many user operations need and the fact that a first-name search is not always supported as a direct filter. All three are named in the user management example doc of the rest-api skill, part of the partner-built Zoom plugin in Anthropic's knowledge-work-plugins repository.